**Q: Anything with "delete" in its name in the Zoom Contact Center Asset Library API needs the delete scope, right?**

One endpoint breaks that rule. The granular OAuth scopes reference shipped with the Zoom plugin in Anthropic's knowledge-work-plugins repository maps the three deleting endpoints like this:

| Endpoint | Scope |
|---|---|
| Delete an asset | `contact_center:delete:asset_library:admin` |
| Delete an asset category | `contact_center:delete:asset_library:admin` |
| Delete asset items | `contact_center:write:asset_library:admin` |

"Delete asset items" is listed under the write scope, the same one used to create, update or duplicate an asset. An app that removes asset items and also deletes whole assets would need both scopes.